A plugin made with **Create with Claude** is tested by trying it on a real request. Start a chat, or a Cowork task in the Claude desktop app, and send the kind of request that the plugin is for. Then check that Claude follows the plugin's skills. This trial is the last of the review steps to complete before relying on the plugin, which is a package of skills, commands, and connectors.